The Gem MCP is the set of tools offered by the Gem plugin in the Claude marketplace, which connects Gem recruiting data with Claude. Gem's listing names four things that a user can do with it in natural language: "query hiring analytics, pull applications, rediscover past talent, and take bulk actions." These capabilities are stated as the listing's own description of the plugin on claude.com.